**My understanding is that an agent's tools are frozen once a Claude Managed Agents session starts. So if I forget an MCP server, I have to throw the session away?**

That understanding is out of date. On May 19, 2026, Claude Managed Agents gained the ability to update an agent's configuration for a session that is already active. Two kinds of configuration were covered: the agent's MCP server configurations and its tool configurations.

A missing MCP server is therefore something to fix by updating the configuration associated with the active session. The announcement named only those two kinds, so don't assume from it that other agent settings can be changed mid-session.